**Audit records for the Claude Cookbook content policy enforcement pipeline**

For production use, the Claude Cookbook content policy enforcement pipeline calls for immutable rulesets and a record of every review. A ruleset is the compiled set of JSON rules; changes are appended as a new version, never edited in place. Each review record holds six things: content, extracted fields, ruleset version, context, verdict and trace. With that record you can answer an auditor's "why?" months afterwards, and you can replay past reviews against a proposed ruleset before deciding to adopt it.